`IZoomVideoSDKPasswordHandler` is the password handler of the Zoom Video SDK for Linux and the first of six classes in the Handlers table of the Zoom plugin's Linux API reference for Claude. `IZoomVideoSDKRecordingConsentHandler` deals with recording consent. `IZoomVideoSDKCameraControlRequestHandler` handles camera control requests, while `IZoomVideoSDKRemoteCameraControlHelper` is for remote camera control. `IZoomVideoSDKProxySettingHandler` covers proxy settings, and `IZoomVideoSDKSSLCertificateInfo` holds SSL certificate info.